A response from Claude can be capped at a maximum length without pushing Claude to fill that length. Given a cap of 1000 tokens, `claude-haiku-4-5@20251001` on Google Cloud's Vertex AI produces the answer it considers appropriate and halts only if going on would pass 1000. The Anthropic Python SDK sets this ceiling with the `max_tokens` parameter of `client.messages.create`, shown here on an `AnthropicVertex` client:

```python
message = client.messages.create(
    model="claude-haiku-4-5@20251001",
    max_tokens=1000,
    messages=[
        {"role": "user", "content": "What is quantum computing? Answer in one sentence"}
    ]
)
```

Treat the number as a spending limit, not as a target length.